**Q: Our team uses the Claude SDKs in several languages. A colleague's Python code calls `client.beta`, but that spelling doesn't match what I see in Go or Java. What's the equivalent?**

It is the same namespace, spelled to suit each language. The Claude client SDKs group calls that run with beta (experimental) features enabled under a beta namespace on the client:

| SDK language | Beta namespace |
| --- | --- |
| C#, Go | `client.Beta` |
| Java, Rust | `client.beta()` |
| PHP | `$client->beta` |
| Python and the other SDKs | `client.beta` |

So your Go code needs the capitalized `client.Beta`, while Java calls `client.beta()` with parentheses. In Python, a Messages request through this namespace is written `client.beta.messages.create(...)`.